**Keep the refusal branch after adding a backup model**

Deleting refusal-handling code once Claude Opus 4.8 is configured as a backup for Claude Fable 5.2 would be a mistake. The Claude API's refusal fallbacks (beta, enabled with `fallbacks`) hand a declined request to another model, and that model may refuse as well. The client then has no answer to show and needs a path for that case. It can recognize the situation, in which every model in the chain refused, by the final response's `stop_reason` being `"refusal"`.